The brand-voice-enforcement skill in Tribe AI's Brand Voice plugin for Claude Cowork has Claude analyze a content request before writing anything. Four things are to be identified. The content type might be an email, presentation, proposal, social post or message. The target audience is described by role, seniority, industry and company stage. The key messages are the message pillars that apply to this piece. Specific requirements cover length, format and any tone overrides.